`social-content-engine`, a skill in Anthropic's Small Business plugin, requires Canva for its connected path and can optionally use HubSpot, Mailchimp, Notion, Shopify and Trello. With no connectors it delivers a calendar, copy and briefs for manual posting. `canva-creator` requires both Canva and HubSpot. Shopify and Square are optional for it: when connected, product photos and prices are read from the store before the owner is asked for them. Its fallback takes a brief in and returns a calendar, copy and asset briefs for manual design and posting.